**Q: Does Anthropic's Excel Demo for the Claude Agent SDK include a sample that builds several sheets and summarizes data by itself? I'd like something simple to learn from.**

The Workout Tracker example fits that description. It is one of the Python scripts in the Excel Demo's `agent/` folder, and it creates a fitness log with automatic summary statistics and multiple sheets. You need Python 3.9+. From the `excel-demo` folder, set up the environment and run the script:

```bash
cd agent
python -m venv .venv
source .venv/bin/activate  # On Windows: .venv\Scripts\activate
pip install -r requirements.txt
python create_workout_tracker.py
```

Like the rest of the Excel Demo, the Workout Tracker is demonstration code meant for local development, not for production or use at scale.